**What does `This conversation is already open in another running Claude session` mean? I only have one terminal up.**

The count of terminals doesn't matter here, because Claude Code background sessions keep running without a terminal attached. This message says that another background session on your machine has the saved conversation of the stopped session you tried to open. While that's the case, agent view (the research-preview screen opened with `claude agents`) and `claude attach` refuse to open the stopped one. Either use the other background session that holds the conversation, or stop it and then open the session you wanted again.